# Code review: a scripted Claude Code run with a permission prompt tool

**Change under review**

```bash
claude -p "Update the changelog" \
  --permission-prompt-tool mcp__permissions__approve > answer.txt
publish-notes answer.txt
```

**Comment 1: check the exit code.** The script publishes whatever lands in `answer.txt`. If Claude Code can't find the MCP tool passed to `--permission-prompt-tool`, it still sends the prompt, then exits on the first tool call with an error and exit code 1. The request is made, yet no answer is produced. Please stop on failure:

```bash
claude -p "Update the changelog" \
  --permission-prompt-tool mcp__permissions__approve > answer.txt || exit 1
publish-notes answer.txt
```

**Comment 2: allow for the server's startup time.** Before the first prompt, Claude Code waits for the tool's server to connect, up to the per-server connection timeout of 30 seconds set by `MCP_TIMEOUT`. If our `permissions` server needs more than 30 seconds, we have to raise `MCP_TIMEOUT`. Check the installed version as well: before Claude Code v2.1.206, startup didn't wait for the connection to finish, so a healthy server that started slowly also triggered the "not found" error.

**Comment 3: verify the setup once before merging.** Run the `claude -p` command again with `--output-format stream-json --verbose` added. In the output line containing `"subtype":"init"`, the `mcp_servers` field should show the server as `connected`. Also confirm that the flag's value matches the name the server really exposes, in the form `mcp__<server>__<tool>`. A connected server with no tool of that name fails with the same error.